# Bronto and Its Connector for Claude

Bronto describes itself as an observability data platform built for petabyte scale. Observability data is the telemetry that running systems emit and that engineers examine to learn what is happening in production. By Bronto's own account, the platform delivers sub-second search across 12 months of always-hot retention, with no rehydration and no waiting on archives.

The Bronto connector, listed in the Claude marketplace, gives Claude direct access to that live telemetry. Its stated purpose has two halves. Users first query their observability data in plain language, and they then turn what they find into monitors, saved searches and Investigation Reports.

## How a question becomes a query

According to Bronto's listing, Claude approaches a question about production the way an engineer would. It locates the datasets that are relevant, looks at their schemas and the values in their fields, and builds precise filters. It then either searches raw events or aggregates them into trends and percentiles. The user describes what they are looking for and does not need the query language up front.

## What the querying covers

The listing names the exploratory operations as discovering datasets, inspecting schemas and searching raw telemetry events over any time range. For summarizing many events at once, the connector supports these forms of aggregation:

- counts
- sums
- averages
- percentiles
- grouping
- time bucketing, which divides results into intervals of time

A raw search returns the individual events that match a filter, while an aggregation condenses them into figures such as a count per group or a percentile per interval.